**When some connections are refused in a multi-session load test**

Say an HTTP or SSE server accepts 48 of 50 sessions and answers "Too many sessions" to the other two. An MCP Inspector load run using `--load-connections` keeps going on the 48, and its `errors` and `errorRate` don't move, because failing to connect is not a failed call. To spot the refusals, check `failed` and `errorMessages` next to `requested`, `opened` and `connectMs`, as in this excerpt with `connectMs` omitted:

```json
"connections": {
  "requested": 50,
  "opened": 48,
  "failed": 2,
  "errorMessages": [{ "message": "Too many sessions", "count": 2 }]
}
```

All of these fields live in the summary's `connections` block.